What happens when a tool asks a question and then returns nothing, or keeps asking forever? Samuel maintains a library-catalog server and wants to see both cases without sabotaging his own code.

The MCP Inspector's test config `test-servers/configs/mrtr-showcase-http.json` has a tool for each. It is a modern (2026-07-28) server that demonstrates multi-round tool results (MRTR): a tool returns `input_required` with an embedded request, and the client answers and retries `tools/call` until the call reaches `complete`.

`mrtr_empty` runs one elicitation round and then completes with an empty result, which has no `content` and no `structuredContent`. An empty result there is the intended outcome.

`mrtr_loop` never completes. The client does not retry indefinitely; it stops at its `MRTR_MAX_ROUNDS` limit. Samuel needs to connect on the modern era for either tool, because the Inspector's **Protocol Era** setting defaults to `legacy`.